After her office upgraded to high-resolution monitors, Fatima noticed that her back-office agent began missing targets it used to hit. Anthropic's May 2026 computer use guide, written for the Claude 4.6 family and Claude Opus 4.7, identifies the likely culprit. According to Anthropic, the primary cause of click inaccuracy at high resolutions is a mismatch between the coordinate space the developer specified and the image the model actually perceives, so predicted clicks land on a display scale different from what the model sees. Anthropic reports that it consistently observed significant accuracy degradation when images exceeded the API limits: 1568 pixels and 1.15 megapixels for the 4.6 family, 2576 pixels and 3.75 megapixels for Opus 4.7. Its fix is to always downscale screenshots to fit before sending them, a change it calls "worth more than almost any other optimization."